# Review Notes: An Internal Memo on Claude API Costs

A team drafted a memo about how its two Claude Console organizations are billed. One buys prepaid usage credits. The other is on monthly invoicing, which bills in arrears under an arrangement made with Anthropic's Sales team. The reviewer corrected four statements.

**Draft:** "If our client times out, the Claude API request is free."
**Correction:** Failed requests are free, and billing covers only successful API calls and completed tasks. A client timeout or disconnect is treated differently. When the request was on track to succeed and the client dropped out in the middle, the request is charged.

**Draft:** "The invoiced organization gets separate bills for API calls and Console usage."
**Correction:** Anthropic aggregates API calls, Console usage and any other services tied to the account, and bills them at standard pay-as-you-go pricing. The invoice comes from Stripe at the end of each calendar month, and the team pays by entering payment details in Stripe.

**Draft:** "The invoiced organization is linked to our Team plan, so the monthly API credits make its API usage free."
**Correction:** Max, Ultra and Team plans include monthly credits for the Claude API, but those credits pay only for the usage they cover. For an organization invoiced through Anthropic sales, usage beyond the credits is billed as usual.

**Draft:** "One click stops automatic credit purchases on the prepaid organization."
**Correction:** The feature is auto-reload, which buys credits when the balance falls below a set threshold. Stopping it takes three clicks on the Billing page: "Manage auto-reload," then "Turn off," then "Turn off" again as confirmation.